**Q: I only bother listing requirements for Claude on big, complicated prompts. For everyday ones it's overkill, right?**

That rule fits the other technique better. Output quality guidelines, the list of qualities you want in a response such as length, format, required elements and tone, belong in almost every prompt you write for Claude. They work as a safety net for getting consistent, useful results.

Even a simple request leaves a lot open. A one-line story prompt could produce 200 words or 2,000. What you can save for complex problems is process steps, the step-by-step instructions used for troubleshooting, decision-making and critical thinking tasks. Treat output guidelines as your default and add steps when the problem calls for them.